A support engineer at a webinar company, Tomás, is designing a status panel that tells staff what a session's recording is doing. He needs the full set of states so that every one gets a label, including the case where there is no room left to save.

In the Zoom Video SDK for Linux, those states are the values of the `RecordingStatus` enum. The reference in the Zoom plugin of Anthropic's knowledge-work-plugins repository lists five:

```cpp
enum RecordingStatus {
    Recording_Start,
    Recording_Stop,
    Recording_Pause,
    Recording_Connecting,
    Recording_DiskFull
};
```

Tomás therefore writes five labels. Three cover starting, stopping and pausing (`Recording_Start`, `Recording_Stop`, `Recording_Pause`), one covers connecting (`Recording_Connecting`), and `Recording_DiskFull` is the full-disk case he was worried about. The values begin with `Recording_`, not with the enum's full name.